**What kind of object comes back when I retrieve a telemetry destination?**

*I'm new to all of this. A teammate told me to call the Claude API's telemetry destination endpoint, and I don't really know what a "destination" is or what the response represents.*

Calling `GET /v1/organizations/telemetry_destinations/{destination_id}`, which sits in the beta organization part of the Claude API, returns a `BetaTelemetryDestination` object. It describes one OpenTelemetry destination, meaning a place where the API delivers spans, the records that make up a trace.

The object covers four aspects of the destination. First is the OTLP/HTTP endpoint that receives the data. Second, the request headers that accompany every delivery to that endpoint. Third, what the exported spans contain. Fourth, which of your workspaces the destination covers.